Getting the Claude sidebar into Docs, Sheets, and Slides takes one installation, not three. Provided the Workspace admin's Marketplace settings permit it, a user visits the Claude listing in the Google Workspace Marketplace and goes through "Install," account selection, "Continue," a permissions review, and "Allow." Files open at the time need a reload before the Extensions menu lists Claude. This is the personal install of Claude for Google Workspace, a beta for Pro, Max, Ultra, Team, and Enterprise plans.